After a turbine fault, a wind farm operator's diagnostic tool collects around 500K tokens of sensor logs. It uses Claude Sonnet 4.5 on Amazon Bedrock, and the engineer samples every third line to make the logs fit.

Claude Sonnet 4.5 and Claude Sonnet 4 have a 200K-token context window and 64K max output, at $3 input / $15 output per MTok (million tokens). Both are retired except on certain cloud platforms: Claude Sonnet 4.5 remains on Amazon Bedrock (bedrock-runtime), and Claude Sonnet 4 on Claude Models on Google Cloud (Google managed).

Claude Sonnet 4.6, 5, 5.5 and 5.6 each offer a 1M-token context window with 128K max output, so the unsampled logs fit. The latest of them, Claude Sonnet 5.6, has the Amazon Bedrock ID `global.anthropic.claude-sonnet-5-6`.